Per-user MCP servers, skills and dynamic config for the Claude Office add-in are covered by an endpoint known as the bootstrap endpoint. MCP here is the Model Context Protocol. Building this endpoint is the job of the `/bootstrap` command, which ships with Claude for Microsoft 365 Install, the Claude marketplace plugin that sets up the add-in's direct cloud access.